This morning the owner of a dog-training app added a teammate to a workspace using an administrator sign-in. By afternoon she is back to editing the app's agent in Terraform from the same terminal, with the administrator sign-in still in effect.

An `ant auth login --profile admin --scope org:admin` sign-in makes `admin` the active profile. Claude Managed Agents resources in the beta Anthropic Terraform provider (`anthropics/anthropic`) on the Claude API need a credential that acts in one workspace, so she has to switch back:

```bash
ant profile activate <profile>
```

The profile to name is the one that `ant profile list` marked `*` before the admin login. If nothing was marked, or `admin` itself was, any other workspace login serves. With no workspace login on the machine, this command creates one:

```bash
ant auth login --profile default
```